Residents of an apartment complex ask a chat assistant about parking, pets and quiet hours. The prototype had one sentence of instructions. Now the whole house rulebook is sent unchanged with every question, and the developer wants Claude to reuse it.

The `system` parameter of `client.messages.create` in the Claude API TypeScript SDK takes two shapes. A simple system prompt can be a plain string:

```typescript
system: "You are a helpful coding assistant. Always provide examples in Python.",
```

A stable prompt that should be cacheable can be passed as an array of text blocks, where the block carries a `cache_control` marker:

```typescript
system: [
  { type: "text", text: STABLE_SYSTEM, cache_control: { type: "ephemeral" } },
],
```

Here `STABLE_SYSTEM` holds the rulebook. Prompt caching is a prefix match, and any byte change in the prefix invalidates everything after it, so the rulebook text has to stay identical from one request to the next.